**A resume check that failed once**

Diego maintains a game engine plugin and works on a long refactor in a git worktree, a separate checkout on its own branch. Resuming the Claude Code session interactively, he reads `Could not verify your worktree <path> this time`. His instinct is to delete the directory and rebuild it.

He should resume again first. The message means Claude Code couldn't verify the worktree, usually for a transient reason. It keeps the binding between the session and the worktree, so another resume retries the check. Meanwhile, the session that just opened is running in the current directory without isolation.

If the message keeps returning, Diego can start a new session and enter the worktree there to get a refusal message that names the cause. That cause can be the main checkout's git metadata instead of the worktree's. In that case he repairs the main checkout and leaves the worktree in place.